**Worked example: two turns with summarized thinking in the Python SDK**

A shopper asks Claude Opus 5.6 about discount order through the Messages API, then changes the coupon. Thinking blocks hold Claude's reasoning apart from its answer, and `"display": "summarized"` puts a readable summary in them.

```python
client = anthropic.Anthropic()

messages = [
    {
        "role": "user",
        "content": "A $120 jacket is 25% off, and I have a $15 coupon. "
        "Sales tax is 8%. Which should the store apply first for "
        "the lowest total, and what do I pay?",
    }
]

first = client.messages.create(
    model="claude-opus-5-6",
    max_tokens=16000,
    thinking={"type": "adaptive", "display": "summarized"},
    messages=messages,
)

messages.append({"role": "assistant", "content": first.content})
messages.append({"role": "user", "content": "What if the coupon is $30?"})

second = client.messages.create(
    model="claude-opus-5-6",
    max_tokens=16000,
    thinking={"type": "adaptive", "display": "summarized"},
    messages=messages,
)

for block in second.content:
    match block.type:
        case "thinking":
            print(f"Thinking: {block.thinking}\n")
        case "text":
            print(f"Answer: {block.text}")
```

Appending `first.content` whole, with its thinking blocks, lets Claude retain its reasoning from turn one when the $30 question arrives. The final loop sorts content by `block.type`, taking `block.thinking` from thinking blocks and `block.text` from text blocks.

The `max_tokens` value of 16000 is shared by reasoning and answer. On a harder problem, thinking could exhaust it before the answer begins. A larger limit or lower effort, the setting for how readily and deeply Claude thinks, addresses that. Resumable Messages, a beta feature, offer a further route: a later request picks up the same reasoning.

The code leaves out two things deliberately. It sets no fixed token budget for thinking, because that mechanism, extended thinking, is deprecated and tied to earlier models. It also uses no prefill of the reply and no forced tool call, since either causes thinking to be skipped or the request to return an error.